After registering an OAuth app with a Model Context Protocol (MCP) server, you hand its details to Claude Code while adding the server. The client ID goes on the command line, and the secret is typed at a masked prompt. This works for HTTP and SSE transports only. The command is `claude mcp add`, with `--client-id` carrying the ID, `--client-secret` triggering the prompt, and `--callback-port` fixing the callback port:

```bash
claude mcp add --transport http --client-id your-client-id --client-secret --callback-port 8080 my-server https://mcp.example.com/mcp
```